Race officials type finish-line notes in free text, and a marathon results app has Claude convert them into rigid records of bib number, time, and division. The organization encrypts its Claude Platform data with its own key, and the developer is considering moving this step to a Claude Mythos model.

The step relies on structured outputs, which are turned off for Claude Fable and Claude Mythos models in organizations that use customer-managed encryption keys (CMEK). Switching to a tool definition is no way around it, because the restriction also includes this tool setting:

```
strict: true
```

To keep structured outputs, the developer should run the conversion on a model outside those two families. With other models, any data that structured outputs store at rest is encrypted with the organization's key.